**Accounting for tool call evaluation costs on Amazon Bedrock**

When estimating costs for the Claude Managed Agents beta on Amazon Bedrock, allow for additional model requests whose purpose is to evaluate a tool call. How AWS charges for them is covered under Charges in AWS's guide to Claude Managed Agents. These evaluation requests can occur under one particular permission policy, which the agent toolset and MCP toolsets get by default where it is available: `auto`.